Claude Opus 4.8 keeps users informed during long agentic traces, meaning extended runs in which the model works through many steps and tool calls. Its user-facing progress updates are more regular and of higher quality. If your harness contains scaffolding that forces interim status messages, such as the instruction "After every 3 tool calls, summarize progress", try removing it when you run on Claude Opus 4.8.